Zoom Team Chat API authentication takes three steps in the Zoom Plugin's API Selection Guide. The app redirects the user to the OAuth consent page, exchanges the returned auth code for an access token, and calls the messages endpoint with that token in an `Authorization: Bearer` header.

```javascript
// Step 1: Redirect user to OAuth consent page
const authUrl = `https://zoom.us/oauth/authorize?response_type=code&client_id=${CLIENT_ID}&redirect_uri=${REDIRECT_URI}`;

// Step 2: Exchange auth code for access token
const tokens = await exchangeCodeForToken(code);

// Step 3: Use access token to send messages
fetch('https://api.zoom.us/v2/chat/users/me/messages', {
  headers: { 'Authorization': `Bearer ${tokens.access_token}` }
});
```